**`as_of` time zones in the Claude for Manufacturing dataset**

The consolidated-dataset contract of the Claude for Manufacturing plugin requires an `as_of` timestamp with a zone on every row. The `data-consolidate` skill finds the zone differently for each ERP. A NetSuite record gives a date and time, and its zone comes from the account's company preference or, failing that, from the source-clock row for NetSuite in `## Plant context`, the plant's setup block. An Infor M3 record's zone is the server clock (`ARS200MI_ServerTimeZone`) or the source-clock row for M3.